**Notebook still shows the old SDK version after an upgrade**

A notebook kernel that imported an earlier `claude_agent_sdk` does not pick up a newly installed release until it is restarted. The version Python is using can be printed like this:

```python
import claude_agent_sdk
print(f"claude-agent-sdk {claude_agent_sdk.__version__}")
```

The number to look for is 0.2.90 or higher, which `pip install -U "claude-agent-sdk>=0.2.90"` provides. Those releases of the Python Claude Agent SDK ship with Claude Code CLI v2.1.154 or newer, the minimum for dynamic workflows (script-driven orchestration of subagents), so nothing else needs setting up.